`deconvolve_spatial` is the complete DestVI pipeline function in the spatial transcriptomics reference of the scvi-tools skill (Bio-Research plugin, anthropics/knowledge-work-plugins). DestVI estimates cell type proportions per spot. The function takes `adata_spatial`, the spatial data, and `adata_ref`, a single-cell reference with cell type annotations. `cell_type_key` names the column in `adata_ref.obs` holding the labels, `n_latent` sets the latent dimensions, and `max_epochs_ref` and `max_epochs_spatial` set training epochs for the reference and spatial models.

```python
def deconvolve_spatial(
    adata_spatial,
    adata_ref,
    cell_type_key="cell_type",
    n_latent=20,
    max_epochs_ref=200,
    max_epochs_spatial=500
):
```